**Q: I'm fairly new to this, so correct me if I've misunderstood. Does the Bright Data plugin give Claude Code tools for browser automation too, and more than sixty of them?**

You have it right. The Bright Data plugin for Claude Code provides access to 60+ MCP (Model Context Protocol) tools, and its Claude marketplace listing says they are for advanced browser automation and data collection. That access sits alongside the plugin's web scraping, search, structured data feeds and guided scraper builder. To put the tools to work, the listing suggests a prompt such as "Use Bright Data MCP to search and scrape results about renewable energy", which it says orchestrates the full suite for complex data collection workflows.